**The `archive` plugin source in Claude Code**

`archive` is a plugin source, that is, a kind of location Claude Code can install plugins from. Version 2.1.224, released August 7, 2026, added it. With `archive`, Claude Code installs a plugin from a zip file fetched over HTTPS, and neither git nor npm is needed for the install. SHA-256 pinning is supported for this source and is optional.